On Claude Haiku 5.5, a prompt cache read is billed at the standard 0.1x the input price. Claude Opus 5.5 and Claude Sonnet 5.5 charge 0.05x, half that rate. A keep-alive request (a replay that refreshes the 5-minute cache) costs little more than a cache read, so by list prices each one is twice as costly, relative to input price, on Haiku 5.5 as on those two models. Choose between the 5-minute default and the 1-hour duration using the any-model rules; the keep-warm recommendations belong to other models.